**Q: Experienced with agents, new to this feature: what do task budgets on the Claude API change, and what must I verify before shipping?**

A task budget is visible to the model. On a supported Claude model, the model sees the budget and paces its work to it.

Four things need checking, and all of them are described at `https://platform.claude.com/docs/en/build-with-claude/task-budgets.md`. First, confirm that your model is on the list of supported models. Second, note the beta header that task budgets use. Third, read what the budget counts, because that determines how you should size it. Fourth, learn what happens once the budget runs out, so that your agent code is prepared for that case.